# "My tool only has a bearer token field": connecting it to Claude Platform on AWS

**The question.** A developer runs a third-party tool that accepts bearer tokens but cannot sign requests with AWS Signature Version 4 (SigV4). AWS credentials live in a separate admin process. Should the developer create a long-lived key in the AWS Console?

**The answer.** Generate a short-term API key from the AWS credentials and give that to the tool. The same advice covers LLM gateways and serverless functions whenever the calling process is separate from the one holding the credentials.

**Testing the token from Python.** Install the beta client, `AnthropicAWS`, which handles SigV4 signing, the region-based base URL and the `anthropic-workspace-id` header. On macOS with Homebrew Python, or in any externally managed environment, `pip` may stop with a PEP 668 `externally-managed-environment` error, so start with a virtual environment:

```bash
python3 -m venv .venv && source .venv/bin/activate
pip install -U "anthropic[aws]"
```

The token generator is a separate AWS library, and its repository README covers installation. With both installed:

```python
from token_generator_for_aws_external_anthropic import TokenGenerator
from anthropic import AnthropicAWS

token = TokenGenerator(region="us-west-2").get_token()

client = AnthropicAWS(api_key=token, aws_region="us-west-2")
```

No special option exists for short-term keys: the token goes into `api_key`, exactly where a Console-generated key would.

**A follow-up.** The developer asks whether their own Python scripts should adopt this snippet permanently. A script that can run `get_token()` locally already has SigV4 credentials, so letting the client sign with SigV4 is usually simpler. The token is for the tool, which has no AWS credentials of its own. It lasts 12 hours at most and must be replaced when it expires.